An initialized Promptfoo configuration already ships inside the `evaluation` directory of the claude-cookbooks Retrieval Augmented Generation (RAG) cookbook from Anthropic. For that reason, someone preparing to run the cookbook's evaluations has no initialization step to perform. The evaluation README states this in a note among its prerequisites and names the command that does not need to be run: `npx promptfoo@latest init`.